Replacing a specialist subagent with something the main agent handles itself takes three moves: what the subagent knows turns into a skill, the APIs it called turn into tools for the main agent, and its route disappears. That procedure, carried out on a single subagent per change and only for a subagent given the verdict `fold`, is the third step of the skill in anthropics/single-agent-loop-kit on GitHub (`skill/steps/03-fold.md`).